**Running Claude's Python or Bash in a sandbox that Anthropic hosts**

Suppose you want Claude to compute statistics over a dataset and produce an output file, and you'd rather not execute the code yourself. The bash tool wouldn't meet that wish, because it is a client tool that your application runs. The Claude API also offers a sandboxed container on Anthropic's infrastructure where Python and Bash code runs for data analysis and file generation. That server tool is the code execution tool.